**Q: Longtime Claude Code user here. I heard you can now talk to it out loud. Could I run a whole session without looking at the screen?**

You can talk to it, but you'll still need the screen. Claude Code supports voice calls, a beta feature for Pro, Max, Ultra, and Team plans. They're available on the web, in Claude Desktop, and on Claude Mobile for iOS and Android.

During a call, Claude replies aloud and relays your requests to the Claude Code session. Permission prompts and plan approvals continue to show up on screen, and you answer them there. Stay within reach of the display whenever the session might need your approval.